# Troubleshooting Questions for Remote MCP Servers

These answers draw on the remote HTTP scaffold reference in the `build-mcp-server` skill, part of Anthropic's `mcp-server-dev` plugin. They concern remote streamable-HTTP MCP servers, which are reached by URL and handle requests at `/mcp`.

**A remote server was added to `claude_desktop_config.json`, and Claude Desktop does not use it. Why?**
Remote servers configured in that file are ignored. For both Claude Desktop and Claude.ai, the route is Settings → Connectors → Add custom connector.

**When a tool fails, the server sends an HTML page with status 500. Is that acceptable?**
No. The skill's deployment checklist asks for structured MCP errors and specifically rules out HTTP 500 responses with HTML bodies.

**What should the server do with a protocol version it cannot handle?**
It should reply with HTTP 400. The checklist says to honor the `MCP-Protocol-Version` header, and rejecting unsupported versions with a 400 is part of that item.

**Do those two status rules conflict?**
They address different cases. Status 400 is the prescribed answer to an unsupported `MCP-Protocol-Version` value, while the rule about HTML-bodied 500s describes how errors should not be delivered.

**Should the hosting platform point its health polling at `/mcp`?**
The checklist calls for a health check endpoint that is separate from `/mcp`, because hosts poll that endpoint.